The sole maintainer of a parts-lookup tool for vintage motorcycles is about to travel for two months. He has heard that Claude's file storage changed, and he fears his untouched service will break while he is away.

It will keep running. The Files API is out of beta and needs no beta header, but migrating off `anthropic-beta: files-api-2025-04-14` is optional. Requests that still send the header keep working and keep the beta shapes:

- List responses are `{ data, has_more, first_id, last_id }`, paged with the `before_id` and `after_id` cursors.
- File objects do not include `expires_at`.
- `Content-Type` on the uploaded file part is required.

His paging loop and uploader already match those shapes, so nothing has to change before the trip. Whenever he drops the header, the requests switch to the current shapes, and the pagination code needs updating then.